Owen plans to run his company's Claude Code sign-in server on a shared build machine where a dozen contractors have root. He reasons that developers see a prompt before risky settings apply, so the machine itself matters little.

Claude apps gateway's threat model leaves a compromised gateway host out of scope, because the host is your infrastructure to secure. It has the upstream credential, and it distributes managed settings to every connected developer. Those settings can include hooks that run shell commands. Control over the gateway's configuration is therefore comparable to control over your MDM, the system that manages company devices.

The prompt that Owen is relying on is the CLI's approval dialog for shell-capable settings. It limits silent changes but doesn't replace host security. He should restrict access to the host and to `gateway.yaml` as tightly as he restricts his MDM.